`client.beta.organization.claude_tag.bundles.repositories` is where the Python SDK exposes the Bundle repositories endpoints of the Claude Tag API, a beta open to Claude Enterprise organizations only. They do two jobs for a Claude Tag Bundle: get its GitHub repositories and update them. Getting them takes the Bundle's `capp_` ID and an Enterprise Admin API key, set in `ANTHROPIC_API_KEY`, that has the `read:claude_tag` scope. One request returns both the write access list and the read-only list.

```python
import anthropic

client = anthropic.Anthropic()

result = client.beta.organization.claude_tag.bundles.repositories.retrieve(
    "capp_011CZkZjLP1cWxj5EtMmdgbq"
)
print(result.repositories)
print(result.read_only_repositories)
```